**Q: I saw someone use Claude to build a side-by-side spreadsheet of vacation destinations. That's just a travel thing, right? I'm choosing between three job offers.**

It isn't limited to travel. The Claude app can research and structure comparisons for any decision where you're weighing multiple options, including destinations, products, investments and job offers. The approach carries over from trip planning: describe the options you're comparing, say what matters most to you, and ask for a structured comparison spreadsheet. For your decision, describe the three offers and list the factors you want compared, then ask Claude to lay them out side by side.